# Troubleshooting sign-in after an identity provider change in Claude centralized management

This entry covers parent organizations using multiple identity providers, a beta feature of centralized management on Enterprise plans and Claude Platform. An identity provider is one single sign-on (SSO) application with optional directory sync. Start any investigation from the affected email domain, because users sign in through their domain's identity provider.

**Nobody on a domain can sign in.**
Look at **Require SSO for Claude** and **Require SSO for Console**, which are turned on per domain as needed. A domain that requires SSO but has no identity provider blocks its users. Routing the domain to a provider in the **SSO sign-in at** column of the **Domains** page resolves this.

**The lockout began when a provider was deleted.**
Deletion removes the provider's domain routing, yet its domains retain their Require SSO settings unless it was the last provider with SSO connected. Users on a domain that requires SSO and has no other provider with SSO set up remain locked out until the domain is routed to another one.

**Users can suddenly sign in without SSO.**
Check whether someone turned off SSO for a provider in the setup portal. That action switches off Require SSO on the domains that route to that provider and to no other provider with SSO set up, and users on those domains can then sign in without SSO. If it was the last connected SSO, Require SSO turns off on every domain of the parent organization.

**Users are asked to pick a provider.**
This is expected. People who can use more than one identity provider choose which one when they sign in.